**How MCP Inspector placeholders are typed**

A numeric placeholder in an MCP Inspector load test is sent as a number when it makes up the entire value, so `page={{rand:1-50}}` delivers an integer to an integer-typed argument. A placeholder embedded in other text, like `user-{{seq}}`, yields a string. The command below uses both forms, giving each of 1000 calls a distinct id and a random page from 1 to 50:

```bash
mcp-inspector --cli <server> --method tools/call --tool-name lookup \
  --tool-arg id=user-{{seq}} --tool-arg page={{rand:1-50}} --load --load-requests 1000
```